**Stopping use of the active profile**

The active profile in Claude Code is the Anthropic profile set by `active_config` in the Anthropic configuration directory, or one named `default`. How you stop using it depends on how you last signed in to it:

- From Claude Code, with a Console account and no API key: run `/logout`.
- With `ant auth login`: run `ant auth logout` in your shell.
- Any other active profile: move its file out of `configs/` in the Anthropic configuration directory.

Afterward, restart Claude Code and run `/login` to select your claude.ai account.